**Estimating Effort: A Warehouse Assistant's Six Findings**

A team running a warehouse assistant on the Claude API with Claude Mythos 5.2 wanted to know which problems would end after one patch. Claude Mythos 5.2 uses preserved thinking: the `signature` on a `thinking` block binds it to the system prompt, tools and prior messages, so rewriting any of those invalidates the reasoning that follows. Causes are ranked in tiers. Tier 0 (fine), Tier 1 (accidental) and Tier 2 (fixable) are one-time work. Tier 3 (recurring) and Tier 4 (stop) keep costing on each conversation that reaches them and are the ones to measure before deciding.

| Finding | Tier | Plan |
|---|---|---|
| Live stock count rendered into the system prompt per request | 1 | Remove the edit |
| Messages altered by conversion to the app's own types and back | 1 | Remove the edit |
| "Confirm quantities" reminder added each turn, then stripped | 2 | Apply the append-only recipe |
| Open-orders block at the tail re-rendered every turn | 2 | Append each update as a new turn |
| `lookup_bin` schema rebuilt mid-conversation | 2 | See below |
| Pinned shift plan rewritten every turn | 3 | Measure drops, then decide |

The schema finding needed discussion because the team had not adopted the `inline-tools-2026-09-15` beta, the only append-only route for redefining a same-name tool. Two options remained. The changed schema could be offered as a new tool, `lookup_bin_v2`, or the first-sent bytes could be kept for the whole conversation with the stale definition accepted. The team chose the new name.

Five findings were scheduled as single patches. The shift plan went to measurement, counted in conversations that broke and the turn at which each broke.